**Q: Twenty years quoting jobs, and when one number moves I usually just fix the bottom line. What would Claude do under the Claude for Manufacturing quoting skill?**

A: It is told not to touch the total directly. The `quote-build` skill has a rule titled "Re-derive, do not patch": when a parameter of the quote changes, Claude re-runs the affected buildup lines (the lines from which the quote's cost is built up) and then shows the diff against the prior revision. The skill's objection to patching a total by hand is that it produces a quote whose cost-basis sheet no longer reconciles with its own front page. That sheet-and-quote package is, as the skill puts it, "exactly the document the estimator was going to defend to their manager."